The /chronology skill, which builds matter timelines in the litigation-legal plugin of Anthropic's anthropics/claude-for-legal repository, tells Claude not to invent events. An event stays out of the chronology if it is not in the documents and is not captured as a fact in `matter.md` (the file holding the matter's theory and key facts) or in the configuration. The chronology's "Gaps" part, which lists expected but missing events, might still call it out as missing.